**I'm trying the ACME Travel merchant portal from anthropics/commerce-agents. The agent staged a rate change, I typed "That works — approve it." in the chat, and the rates didn't move. Did I break something?**

Nothing is broken; that is the default behavior. In this portal a staged change, meaning one that has been proposed but is not yet live, is applied by the button on its preview card. An approval typed in chat applies nothing until the change is approved on that card. If you want a chat approval to apply the change, set this variable:

```bash
MERCHANT_REQUIRE_HOST_APPROVAL=0
```

Without that setting, the preview card's button remains the way to apply it.